**Q: Which call kicks off a Westlaw Deep Research run, and what arguments does it take?**

The `cocounsel-legal:deep-research` skill in the CoCounsel Legal plugin has Claude start research with this MCP tool:

```
legal_research_start_deep_research(query, jurisdictions)
```

The `query` parameter is a required string that holds the legal research question. The `jurisdictions` parameter is optional and takes a list of strings with up to 3 entries, for example `["California", "New York"]`. In response, the call returns a `conversation_id` and an initial `status`, and the ID is what later calls in the workflow use to refer to the run.